An insurance-quote site reaches Claude through a cloud platform from PHP. A developer wants a hook that adds a header to each request, but she worries that editing a signed request will break the signature. She has sketched code to re-sign it herself.

With the Anthropic PHP SDK, that code is not needed. Her hook is middleware, which runs around each HTTP request and passes it along with the `$next` closure. Refreshing access tokens, and signing or authorizing requests to cloud platforms, happen inside the innermost `$next`, after the middleware has made its edits:

```php
$tag = fn ($request, \Closure $next) => $next($request->withHeader('my-header', 'value'));
```

The request is signed after `my-header` has been added. If a middleware calls `$next` more than once, for instance for a custom retry, signing happens again on each of those calls.